The engineering vice president of an appliance maker is planning a Claude project that touches product design, engineering and operations in many countries. She would rather hire one firm for all of it than coordinate several.

Capgemini, a Global Premier partner on the Claude Service partners page, says it offers that breadth. It describes itself as an AI-powered global business and technology transformation partner. By its account, it has nearly 60 years' heritage and 420,000 team members in 50+ countries, and it delivers end-to-end services across strategy, technology, design, engineering and operations.

She can match those five service areas against the parts of her project, then ask Capgemini whether its 50+ countries include the ones where her company works. The entry at claude.com/marketplace/service-partners carries the Global Premier label and links out in a new tab.